Priya leads a small engineering team that builds on Anthropic's API. While updating her team's planning notes, she wants to record when it became possible to have their agents run tools somewhere other than Anthropic's own machines, and how mature that option was at launch.

The date she needs is May 19, 2026. On that day Anthropic announced self-hosted sandboxes for tool execution in Claude Managed Agents. A self-hosted sandbox is an environment that the customer controls and configures, and the agent's tools run inside it.

Two details belong beside the date in her notes. The feature was released in public beta, so she should label it as a beta. The announcement also listed the account type as API, which matches the kind of account her team uses.